**`repository_limit_exceeded` on a Claude Tag Bundle, yet my list has only 300 entries. How?**

List length is one of four limits in the Claude Tag API (beta, Claude Enterprise organizations only). An update that adds an entry returns `400` with that code if it exceeds any of these:

- 1,000 distinct entries in a list you add to, where `owner/*` counts once
- 32 GitHub organizations and personal accounts in which the Bundle holds access
- 5,000 individually named write-access repositories in one GitHub organization or personal account
- 5,000 read-only repositories in one GitHub organization or personal account

The last three also count access that reads leave out, such as access to a personal account's repositories or a disconnected GitHub organization. Updates that add nothing aren't subject to these limits.